During a session of Claude Managed Agents, a beta feature, Claude can run commands, edit files and search text on its own initiative with the built-in tools. Which of those abilities it has is settled by the developer, who names the tools that the agent may use. A developer who wants an agent without file editing, or with only three tools, makes that decision in one place: the agent configuration, through its `tools` list.